**I'm new to this. Every single request I send to Claude Platform on AWS fails with "Outbound web identity federation is disabled for your account". Did I break something?**

You've hit the most common setup error on Claude Platform on AWS. The message appears on every request when a one-time account step has been skipped. The platform's gateway relies on an AWS STS capability called outbound web identity federation to mint a token for Anthropic, and AWS accounts have that capability off by default.

Enable it with the AWS CLI:

```bash
aws iam enable-outbound-web-identity-federation
```

You do this once for each AWS account. Afterward, `aws iam get-outbound-web-identity-federation-info` verifies the setting.